`allow_package_managers` and `allow_mcp_servers` open package registries and configured MCP endpoints under `limited` networking in a Claude Managed Agents environment, but they add no hosts for the `web_search` or `web_fetch` tools. If `allowed_hosts` lists no hosts, no call to either tool returns a page or a search result. That is the outcome with this JSON block:

```json
{"networking": {"type": "limited", "allow_package_managers": true, "allow_mcp_servers": true}}
```